**Am I remembering correctly that the matter.md template in the product-legal plugin offers contract-style categories like NDA and renewal for the matter type?**

Yes. In the matter-workspace skill of Anthropic's claude-for-legal product-legal plugin, `matter.md` is the file that describes one client engagement, and its template reads:

```markdown
## Matter type

[vendor MSA | customer agreement | NDA | SaaS subscription | amendment | renewal | other — with one-line rationale]
```

That makes seven options, with a one-line rationale to go with the choice. The skill's intake interview for a new matter suggests a different set for product-legal: launch, feature review, marketing claim review, risk deep dive, product area (standing), or other.